**Troubleshooting `helm upgrade` for MCP Tunnels**

These entries cover the Helm chart for MCP Tunnels, the private beta feature that links Claude to MCP servers inside a private network. A route in this chart maps a subdomain prefix to an upstream MCP server URL.

**Symptom: a deleted route is still there after the upgrade.**
Check whether the command used `--reuse-values`. Helm deep-merges map fields, so removing a route this way fails, and it fails without an error. Keep a complete values file that describes the whole configuration, remove the route there, and pass the file with `-f`.

**Symptom: the cluster runs a chart version that nobody reviewed.**
The upgrade probably omitted `--version`. In that case Helm pulls the latest chart from the registry, which can differ from the one your team inspected. Include the flag on every `helm upgrade`.

**Question: the Tunnels API token was revoked after install. Does editing a route need a new one?**
It does not. Configuration changes such as routes, replicas and NetworkPolicy require no API token, because upgrades skip the setup Job unless `api.token` is passed.

One command satisfies all three entries. It pins the version, supplies the full values file and carries no token:

```shell
helm upgrade mcp-tunnel \
  oci://us-docker.pkg.dev/anthropic-public-registry/charts/mcp-tunnel \
  --version 0.1.0 \
  -n mcp-tunnel \
  -f values.yaml
```